# How to run a Message Batch from submission to results

A Message Batch, in the Claude API's beta Message Batches API, is a group of Message creation requests sent together. Working with one takes three steps.

**1. Submit the batch.** Send the Message creation requests to the create endpoint:

```
POST /v1/messages/batches
```

**2. Poll until it completes.** Polling means asking for the batch's state repeatedly. Use the retrieve endpoint, with the batch's identifier in place of `{message_batch_id}`:

```
GET /v1/messages/batches/{message_batch_id}
```

This endpoint is idempotent, meaning that repeating the call has the same effect as making it once, and it can be used to poll for completion. Its response includes a field named `results_url`. To reach the batch's results, make a request to `results_url`.

**3. Read the results.** The results endpoint streams a batch's results as a `.jsonl` file:

```
GET /v1/messages/batches/{message_batch_id}/results
```

Code that reads the results should not assume that each request produced a Message. The processing result for a request, called `BetaMessageBatchResult`, holds different content depending on what happened:

- When processing was successful, it holds a Message output.
- When processing failed, it holds an error response.
- When processing was not attempted, it holds the reason, such as cancellation or expiration.

A reader that handles all three cases can tell a request that failed apart from a request that was never tried.